**Q: Which numbers and deal terms appear on a teaser drafted with the Investment Banking plugin's teaser skill?**

In the teaser skill from Anthropic's anthropics/financial-services repository, the financial summary template has five rows: Revenue ($XXM), Revenue Growth (XX% CAGR, or compound annual growth rate), EBITDA ($XXM), EBITDA Margin (XX%) and Employees (XXX). EBITDA is earnings before interest, taxes, depreciation and amortization. The skill's anonymization check can alter these, dropping a headcount that is too distinctive or using revenue ranges in a small sector. Deal terms go in the transaction overview, which runs 2-3 sentences. It states what is being offered (a 100% sale, a majority stake or growth equity), gives the indicative timeline, and provides contact information for expressions of interest.